**Looking up one execution of a Managed Agents deployment**

A developer who holds the ID of a particular deployment execution and wants its stored record sends a GET request to the Claude API path shown here, with the ID filled in:

```
GET /v1/deployment_runs/{deployment_run_id}
```

That record is called a deployment run. The operation that fetches it is named Get Deployment Run, and it belongs to the beta part of the Claude API.